Which npm dependency does a TypeScript app add so that its Claude calls use Google credentials and Marketplace billing while Anthropic runs the API? That setup is Claude Models on Google Cloud (Anthropic managed), and its TypeScript client, still in beta, is created like this:

```typescript
import { AnthropicGoogleCloud } from "@anthropic-ai/google-cloud-sdk";
const claude = new AnthropicGoogleCloud();
```

The import resolves once the project has run `npm install @anthropic-ai/google-cloud-sdk`, the package that ships `AnthropicGoogleCloud`.